**Handling a schema run that returns no data**

Claude may decline a request, or a non-interactive Claude Code run may otherwise finish without producing data that fits the requested JSON Schema. The JSON response then omits the field that would have held that data. For this reason, code that parses the output of `claude -p --output-format json` with `--json-schema` should test for the presence of `structured_output` first and read it only when it is there.